`block.from.model` and `block.to.model` are the fields of a `fallback` content block that name the model that declined and the model that continued. Such blocks appear in Claude API responses to requests that used the beta `fallbacks` parameter, one for each model that ran and declined this turn. Sticky turns carry no such block. TypeScript code narrows on the block type first:

```typescript
for (const block of response.content) {
  if (block.type === "fallback") {
    console.log(`${block.from.model} declined; ${block.to.model} continued`);
  }
}
```